**Q: Parsing `claude plugin list --json` in a script. Which fields are guaranteed?**

Four: `id`, `version`, `scope`, and `enabled`. Claude Code prints an array with one object per installation, and every object carries those fields. `enabled` is a boolean that says whether the plugin is enabled in your merged settings. An entry cut down to the guaranteed fields looks like this:

```json
[
  {
    "id": "formatter@my-marketplace",
    "version": "1.0.0",
    "scope": "project",
    "enabled": true
  }
]
```

Everything else, such as `installPath`, `errors`, or `mcpServers`, shows up only when it applies, so check that a field exists before reading it. Adding `--available` changes the top level from an array to a single object.